**Do I really need a version header on Compliance API calls? Only one of my calls complains.**

Most of my Claude Compliance API requests go through, but one came back with `anthropic-version: header is required`. Is that endpoint broken?

**Answer:** It's working as designed. That message is a 400 with `error.type` set to `invalid_request_error`, and it means the request had no `anthropic-version` header at all. Only some Compliance API endpoints return it, and the Security posture endpoint is one of them, so a missing header can go unnoticed until you call such an endpoint. Don't patch just the failing call. Set `anthropic-version` to an available API version on every request, for example in the shared code that builds your headers, and then resend.